Lena, a data journalist, asked the API to omit search results that Claude's code had already processed. Most vanished, but some responses still contain complete results, and she suspects a bug.

This can be the intended behavior of `response_inclusion` on the `web_search_20260318` tool in the beta Messages API. The field governs result blocks only when a completed `code_execution` call in the same turn consumed the result. In that case `"full"`, the default, returns the complete content, and `"excluded"` drops the nested `server_tool_use` block and its result block entirely.

```json
{"type": "web_search_20260318", "name": "web_search", "response_inclusion": "excluded"}
```

Two cases ignore the setting. Results from direct calls, and results from `code_execution` calls that paused before completing, are always returned in full so they can be sent back on the next turn. Lena should check her remaining results against those two cases.